**Resolving live errors before users feel them**

A team that wants faults in a deployed application found and repaired before they reach users can hand that job to Claude. Monitoring a live system and fixing its errors automatically when they appear is a second role for Claude, alongside the familiar one of writing code in an editor. The pattern is known as automated debugging, and it is taught in the Claude with Amazon Bedrock course on Claude Academy.